Compare two requests made to a memory-curation job in Claude Managed Agents. "Fix the count in section Z" targets particular text and generally has no effect, because the job is a synthesis pass over its inputs, not an editor. Naming a focus area, marking content to keep unchanged, or setting a store-wide convention works at the right level. Such guidance belongs in the optional `instructions` field of a dream (`Instructions` in C# and Go; research preview on the Claude API), as in this Python argument:

```python
instructions="Focus on coding-style preferences; ignore one-off debugging notes."
```